Building a long-running harness on the Agent SDK can begin in two ways. One is to scaffold the agent from inside Claude Code with the `agent-sdk-dev` plugin, and the other is to start by hand from the autonomous-coding quickstart or the agent-sdk-workshop curriculum. The mechanisms to reproduce exist as shell hooks, which map one-to-one onto `PreToolUse` and `Stop` callbacks. Those hooks, and both suggestions, come from anthropics/cwc-long-running-agents, which SDK developers use as a pattern reference.